Knowing which country a supplier is in does not settle what money its prices are quoted in, as far as the claude-for-manufacturing plugin is concerned. Only an ISO code that the supplier actually stated is recorded, and a bid that names none gets null. The supplier-bid contract applies this rule to the `currency` field of the supplier bid record.